`onMeetingStatusChanged` is the callback that times the setup work in a Custom UI app built on the Zoom Meeting SDK for Windows. When it fires with `MEETING_STATUS_CONNECTING`, the app creates its window and the Custom UI manager. When it fires with `MEETING_STATUS_INMEETING`, the app creates its video elements, such as the active speaker element and the elements for specific participants. The Zoom plugin's Custom UI example in Anthropic's knowledge-work-plugins repository divides its steps this way.